A cancer researcher measured both gene expression and open chromatin in the same cells. Her expression data already carries cell type labels, while the chromatin side has none, and she wonders whether her accessibility-only workflow is the right tool. The PeakVI reference in the scvi-tools skill of Anthropic's bio-research plugin covers this case briefly under integration with scRNA-seq.

For multiome data, or for separate RNA and ATAC measurements taken from the same cells, it points to two options. One is MultiVI, for joint RNA+ATAC analysis. The other is the WNN approach, short for weighted nearest neighbors. The reference also notes that labels can be transferred from RNA to ATAC using a shared latent space, which is how her expression-based cell types could reach the chromatin data. These are pointers only; the PeakVI reference gives no working code for the integration.